**`--dangerously-load-development-channels` needs an interactive session**

`--dangerously-load-development-channels` lets Claude Code load a custom channel that isn't on the approved allowlist during the channels research preview. A channel is an MCP server that pushes events into the session. The flag works only in an interactive session, where Claude Code can display its confirmation prompt. When it is passed in non-interactive mode with `-p`, or through the Agent SDK, Claude Code ignores it and the channel doesn't register.